**I'm puzzled. One step in my GitHub Actions job gets GitHub's OIDC token and a later step runs the Anthropic SDK. Nothing passes between them, so how does the SDK find the token?**

A file on the runner joins the two steps. For Workload Identity Federation (WIF), the job sets `ANTHROPIC_IDENTITY_TOKEN_FILE` to a path:

```yaml
env:
  ANTHROPIC_IDENTITY_TOKEN_FILE: /tmp/gha-jwt
```

Your fetch step writes GitHub's OIDC token, a JSON Web Token (JWT), to that path. An Anthropic SDK client created without credentials then reads the file and exchanges the JWT for an Anthropic access token on its first request to the Claude API. The read happens again later: each time the SDK refreshes the access token, it rereads the file and uses whatever JWT is there. The job also needs the federation ID variables set alongside this one.